A recruiting platform adds a new agent every few weeks: one for scheduling, one for screening, one for outreach. Its launch checklist has a line reminding the developer to enroll each new agent in daily session reviews, and that line has been missed twice.

Risk detection in self-hosted Claude Managed Agents, where Claude reviews sessions for risky behavior, lets the team choose which agents it covers. The best practice is to turn it on for all agents. Agents created later are then reviewed automatically.

For the recruiting platform, that means turning on risk detection for all agents during setup and dropping the checklist line. The next agent the team creates is covered without an enrollment step. Checks are billed to the organization.